**Which `AnthropicClient` options have defaults?**

*Of `ApiKey`, `AuthToken` and `BaseUrl`, what do I get if I set nothing? And how do I point the client at a different host?*

Only `BaseUrl` has a default in the Anthropic C# SDK, and it is `"https://api.anthropic.com"`. The two credential options, `ApiKey` and `AuthToken`, have no default value. To send requests somewhere else, either set the `ANTHROPIC_BASE_URL` environment variable or assign the property:

```csharp
using Anthropic;

AnthropicClient client = new() { BaseUrl = "https://example.com" };
```

The client still needs a credential from somewhere, because the Claude API returns a 401 error without one. It can come from those two options, a CLI sign-in or Workload Identity Federation.